Lena supervises building inspections for a housing association. She wants to see what inspectors entered on their checklists, which choices a question offered, which sign-offs exist and who is on the account. The checklists are in Process Street, and she works in Claude.

The Process Street integration for Claude includes four form field tools: `listFormFields`, `listFormFieldOptions`, `listFormFieldValues` and `listFormFieldValuesByTask`. Their names separate the fields themselves, their options, their values and their values by task. Two further tools, `listApprovals` and `listUsers`, fit Lena's questions about sign-offs and people. All six names start with "list". Separately, the description on the integration's Claude marketplace listing says that users can update form fields and ask questions about their Process Street users.